Three client projects at a small agency each need login with Claude accounts: a catering order site with its own server, a desktop label-printing program with no server, and a paint-color mixer that lives entirely in the browser.

For signing in with Claude, which is in beta, every OAuth app has a client type, decided by whether there is a back end (a server that you run).

* The catering site has a back end, so it is a confidential client.
* The label printer has none. Desktop, mobile, and CLI apps without a back end are public clients.
* The paint mixer is the tricky case. The Claude Console lists browsers under **Public client**, but the token endpoint doesn't support CORS. The agency adds a back end to the mixer and chooses a confidential client.